**Claude's supported image formats**

JPEG, PNG, GIF and WebP are the four image formats that Claude supports for upload. A photo saved as a JPEG, a screenshot saved as a PNG, or a picture stored as a GIF or WebP file is in a supported format. These four make up Claude's image list, which is separate from its list of supported document types such as PDF and DOCX.